**Four mistakes to avoid when connecting code to a Claude deployment in Microsoft Foundry**

In Microsoft Foundry, a deployment is the Claude model instance that API requests call, and it lives inside a Foundry resource.

**Sending the model ID when the deployment has another name.** The `model` parameter carries the deployment name. A deployment that kept its default name, such as `claude-opus-5-6`, happens to match the model ID. One created as `my-claude-deployment` has to be called with `model="my-claude-deployment"`.

**Choosing a throwaway name with plans to rename it.** A deployment's name cannot be changed after creation. You can, however, deploy the same model more than once under different names, which is also how teams keep separate configurations or rate limits.

**Pasting the API key into a committed file.** The key appears in the new Foundry portal under Build > Models: open the deployment, select the Details tab, and copy Key. The Target URI on that tab is the endpoint URL. Anyone holding the key can make requests to Claude through your Foundry resource, so it should never enter version control or be shared publicly.

**Overlooking the environment variables.** The Foundry client in Anthropic's SDKs reads three variables automatically when they are defined:

| Variable | Holds |
| --- | --- |
| `ANTHROPIC_FOUNDRY_API_KEY` | The API key |
| `ANTHROPIC_FOUNDRY_RESOURCE` | The resource name, for example `example-resource` |
| `ANTHROPIC_FOUNDRY_BASE_URL` | The full base URL, as an alternative to the resource name |

The third variable works as that alternative in every SDK except C#, so a C# service should supply the resource name.